**Troubleshooting: `Targets.Update` doesn't compile for a Claude Tag bundle (Anthropic Go SDK)**

**Symptom.** Go code written against anthropic-sdk-go fails to build on this line:

```go
target, err := client.Beta.Organization.ClaudeTag.Bundles.Targets.Update(ctx, targetID, params)
```

**Cause.** A Claude Tag bundle, an organization resource identified by a bundle ID, has five beta sub-resources under `client.Beta.Organization.ClaudeTag.Bundles`, namely `Plugins`, `Repositories`, `Credentials`, `Domains` and `Targets`. They share the URL prefix `/v1/organizations/claude_tag/bundles/{bundle_id}/`, but their method lists differ. `Credentials` and `Domains` offer `New`, `Get`, `Update`, `List` and `Delete`. `Targets` offers four of those and lacks `Update`, so code copied from a credentials or domains routine breaks at that call.

**What to call.** Limit target code to `New`, `Get`, `List` and `Delete`. The calls below assume params structs that are already filled in.

```go
created, err := client.Beta.Organization.ClaudeTag.Bundles.Targets.New(ctx, bundleID, newParams)
fetched, err := client.Beta.Organization.ClaudeTag.Bundles.Targets.Get(ctx, targetID, getParams)
removed, err := client.Beta.Organization.ClaudeTag.Bundles.Targets.Delete(ctx, targetID, deleteParams)
```

`New` needs `newParams` to be an `anthropic.BetaOrganizationClaudeTagBundleTargetNewParams` and sends POST `/v1/organizations/claude_tag/bundles/{bundle_id}/targets`. `Get` and `Delete` take the `targetID` string and send GET and DELETE to `/v1/organizations/claude_tag/bundles/{bundle_id}/targets/{target_id}`.

**A related type error.** If the build then complains about the result types, check your variable declarations. `created` and `fetched` are both `*anthropic.BetaClaudeTagBundleTargetUnion`, a union type whose name ends in `Union`. `removed` has a type of its own, `*anthropic.BetaClaudeTagDeletedBundleTarget`.